**What comes back after deleting an invite?**

*I'm writing a typed wrapper around the Claude API's organization endpoints. I figured deleting an invite would hand me an empty body. Is there anything to parse?*

There is: the body is not empty. The Delete Invite endpoint (`DELETE /v1/organizations/invites/{invite_id}`, a beta organization endpoint for deleting a pending invite) returns an object with three fields:

- `type`: the deleted object type, always `"invite_deleted"`.
- `invite_id`: a string.
- `id`: a string with the ID of the Invite. It is deprecated and always equals `invite_id`.

For your wrapper, model `type` and `invite_id` as the fields callers use, and mark `id` as deprecated if you expose it.